**Timeline: one matter from opening to archive in the Privacy Counsel Plugin**

The matter-workspace skill in the privacy-legal plugin of Anthropic's claude-for-legal repository has five subcommands. Following one matter, here with the slug (short folder name) `acme-msa-2026`, shows where each fits.

**Opening.** `/privacy-legal:matter-workspace new acme-msa-2026` creates the workspace after a short intake. Claude asks who the client is, who the counterparty or counterparties are, what type of matter it is and what confidentiality level applies. It also collects 2–5 sentences of key facts, the slugs of connected matters, and any departures from the practice playbook. The skill's own examples of such overrides are "client requires 24-month LoL cap not 12", a different liability cap, and "counterparty is a strategic partner — relationship-preserving tone".

**First files.** The answers go into `matter.md`, built from a template. A lone "Opened" entry starts `history.md`, and `notes.md` begins blank.

**Activation.** Creating the matter does not make it active. Claude is instructed to ask first, and the user can then run `/privacy-legal:matter-workspace switch acme-msa-2026`.

**Checking status.** At any point, `/privacy-legal:matter-workspace list` shows the matters with their status and flags the active one.

**Stepping away.** `/privacy-legal:matter-workspace none` detaches from whatever matter is active so that work continues at practice level only.

**Closing.** `/privacy-legal:matter-workspace close acme-msa-2026` records the close date in `history.md` and moves the folder to `matters/_archived/acme-msa-2026/`. Nothing is deleted. The skill draws a line between archiving and deletion: closed matters stay readable for retention and conflicts purposes.